If a user asks Claude to revise an installed skill named `research-helper`, the packaged result should be `research-helper.skill`; a renamed `research-helper-v2` is the outcome to avoid. The rule behind this example is that an updated skill keeps its directory name and its `name` frontmatter field exactly as they were. "Preserve the original name" is how skill-creator, from the anthropics/claude-plugins-official repository, phrases it, and the guidance applies on Claude.ai and in Cowork alike.